**Q: Can we see the results of skill and plugin security scans centrally? We already run a collector for Claude Desktop on 3P.**

You can. In Claude Desktop on 3P (third-party mode), `skillScanningEnabled` scans each skill or plugin that a user creates or uploads before it can be used. With that key on, your collector gets one record for each finished scan, provided that `otlpEndpoint` is set and `otlpDesktopLogLevel` is not `off`.

Each record holds four things: the name, a scan id, the verdict and the model's summary. The summary may quote the scanned files, so text from a user's skill or plugin can reach your collector. Items that the app does not scan, such as marketplace plugins, have no scan to report.